A rule introduced halfway through a session, such as a team's typing policy for code review, usually needs to hold for all later requests. In the Claude Messages API that needs no extra setting. Append the rule to `messages` with `role: "system"` and omit `clear_at`. Each request that still contains the message delivers its text to the model at the spot where it sits. This is the `clear_at: "never"` behavior, the default. Only the beta value `"next_user_message"` (header `mid-conversation-system-clear-at-2026-08-21`) makes such a message stop after one turn.